**Huh. I retrieved a brand-new user profile and `programs` already has a `cyber` key. Did this customer get into the program somehow?**

The key tells you nothing about that. On the Claude API, every user profile (the record for one of your end customers) has every key in `programs`, including `cyber` and `efs` (Enterprise Frontier Safeguards). What matters is the value under the key. A program applies to the user profile when the value is an object whose `status` is `active`. Otherwise that object's `status` is `pending` or `rejected`. A value of `null` means Anthropic has no status to report for that program. Test for `status` being `active` rather than for the key's presence.